A tool call in a Claude Managed Agents (beta) session can pause for approval, as may happen under the `auto` permission policy, and the application then has to answer. There are two ways to get that answer: put the question to a person, or evaluate the call against the developer's own rule. In a Rust streaming loop, either approach goes inside a developer-written function such as `approve`, which is given the tool's name and input.